Someone in sales posted a detailed export bug in the company's general Slack channel. Lucía, the engineering manager who spotted it, normally pastes such reports by hand into the channel of the team that owns the code and then asks for a fix there.

Claude Tag's `!fork` command forks the thread into the owning team's channel, and the fix prompt goes in the fork. Lucía writes:

```text
@Claude !fork #data-platform in acme/data-pipeline, reproduce the bug described in the linked thread, fix it, and open a draft PR. Done means CI is green and the PR links back here.
```

Two conditions apply. Both channels must be public, and both Lucía and Claude must be in the target channel, here `#data-platform`. Fixing the bug also requires a code connection such as GitHub, which lets Claude read the repository and open the draft pull request.